Custom connectors join Claude directly to the tools and data sources a person works with. There are two ways to get one: point Claude at a remote MCP (Model Context Protocol) server that already exists, or build a remote MCP server of your own to connect with any tool. A security caution comes with the feature. The service on the other end may be one that Anthropic hasn't verified, and after the connection is made Claude is able to access that service and take action in it.